Before agreeing to drop API keys, the lead engineer of a legal-citation formatting tool wants one thing explained: if the app sends only a token from its own cloud, how does Anthropic decide to trust it, and what comes back?

Under Workload Identity Federation, the workload presents a signed JWT (JSON Web Token) from its identity provider. Anthropic validates that JWT against trust rules configured in the Claude Console. If it passes, Anthropic returns a short-lived access token bound to a service account in the organization.

The engineer must configure three resources in the Claude Console before any workload can federate:

- a service account, the non-human identity that the token acts as;
- a federation issuer, which registers the identity provider;
- a federation rule, which says which JWTs from that issuer may act as that service account.